**How do I size a pooled group budget in Claude Enterprise, and will I be warned before it runs out?**

The setup offers a starting point: it suggests an amount based on the group's recent usage. A pooled group budget is the single monthly budget that a group shares in Claude Enterprise. Warnings come by email, at four thresholds: 50%, 75%, 95%, and 100% of a budget. Those alerts go to admins with billing permissions, so three notices arrive before the budget is fully used and a fourth arrives when it reaches 100%.